A retail analytics team runs its product-description generator through Claude Models on Google Cloud (Anthropic managed). A developer testing from the terminal is about to reach for `--workspace-id` and `--base-url`, as she did on an earlier project. For this platform, the `ant` CLI provides a separate group of global flags to use instead of those two:

- `--google-cloud-project`
- `--google-cloud-workspace-id`
- `--google-cloud-location`
- `--google-cloud-base-url`

She passes the ones she needs on the command and leaves out `--workspace-id` and `--base-url`:

```bash
ant models list \
  --google-cloud-project <project> \
  --google-cloud-workspace-id <workspace-id> \
  --google-cloud-location <location>
```

The values in angle brackets are placeholders for her team's own project, workspace, and location. These four flags are specific to the Anthropic-managed offering on Google Cloud.